**Decision guide: which Managed Agents session field answers your question?**

The session object from the Claude API's beta `POST /v1/sessions` endpoint records what the agent may spawn and what it may write to. Pick the field by the question that you need answered.

**If you need to know whether the agent can spawn session threads,** open `agent.multiagent`. In a `multiagent_20261001` configuration, `subagents` with `type: "disabled"` rules spawning out. The type `"enabled"` permits it and comes with `inline_agents` and `predefined_agents`.

**If you want to inspect the saved agents it can spawn,** read `subagents.predefined_agents`. Every item is a complete `agent` definition: `id`, `version`, `name`, `description`, `model`, `system`, `tools`, `skills`, `mcp_servers` and `execution_identity`.

**If you are asking whether it can define new agents as it goes,** read `inline_agents`. Inline agents are defined when the agent spawns a thread, or in a workflow run's plan, and they are not saved, which is what separates them from predefined agents.

**If you need to know whether a mounted memory store is writable,** find its `memory_store` entry in `resources` and read `access`. The mode defaults to `read_write`, and `read_only` makes the mount a read-only filesystem.

**If you need the store's location in the container,** take it from `mount_path`, for example `/mnt/memory/user-preferences`. The value is derived from the store's name and is output-only, so it is read from the response and cannot be supplied.

**If you want the store's current name,** the session resource may be out of date. Its `name` and `description` are snapshots from attach time, and renaming the store afterward does not update the resource.